**Handler order for Claude API errors in Ruby, PHP and Java**

To treat one specific Claude API error code differently from the rest of its HTTP status, place its handler ahead of the broader one. In Anthropic's Ruby, PHP and Java SDKs, a parent class swallows its subclasses, so the general 429 class also matches spend-cap errors. Ruby code rescues `Anthropic::EnforcedSpendLimitReachedError` before `RateLimitError`. PHP code catches `Anthropic\EnforcedSpendLimitReachedException` before `RateLimitException`, and Java code does the same with `com.anthropic.models.EnforcedSpendLimitReachedException`.

```ruby
begin
  # call the Claude API
rescue Anthropic::EnforcedSpendLimitReachedError => e
  # narrower class first
rescue Anthropic::Errors::RateLimitError => e
  # remaining 429 responses
end
```